Somewhere in her company's files, Noor knows, there is a letter from an authority and the receipt for a camera lens, both under unhelpful names. Her film production UG is also about to hire its first employee and has no contract drafted.

The Legistry connector in the Claude marketplace handles both sides of this document work for GmbH and UG companies that keep their data in Legistry. For existing papers, its listing says Claude can search, read and name receipts (Belege), contracts (Verträge) and official notices (Bescheide). For new papers, Claude can draft employment contracts, loan contracts, management contracts and shareholder resolutions (Gesellschafterbeschlüsse).

Noor can ask Claude to find and read the notice and the receipt, give them clear names, and draft the employment contract. According to the listing, read-only tools run without a question, while Claude asks her permission before every change.